**Q: Why is the Token Weather chart made of little block characters? A proper graphic seems like it would look nicer.**

A graphic was the original plan. The idea that Claude wrote for the Token Weather mod called for drawing the chart with the `Svg` element, using `ui.render` on the `AbovePrompt` component, which is the band above the Claude Code prompt. The terminal can't draw `Svg`, however, and `AbovePrompt` is drawn on the terminal surface only. The build replaced the graphic with a row of block characters, such as `▁▂█`, which chart context use over the last 12 turns.